**Reference Table: The 23 Tools of the Attio Integration for Claude**

The Attio integration lets a user search, manage and update an Attio CRM (customer relationship management system) from Claude. Its Claude marketplace listing names 23 tools, which can be sorted into six groups by the kind of data in their names.

| Group | Count | Tools |
|---|---|---|
| Records and attributes | 7 | `create-record`, `update-record`, `upsert-record`, `get-records-by-ids`, `list-records`, `search-records`, `list-attribute-definitions` |
| Notes | 4 | `create-note`, `get-note-body`, `search-notes-by-metadata`, `semantic-search-notes` |
| Tasks | 3 | `create-task`, `update-task`, `list-tasks` |
| Emails | 3 | `get-email-content`, `search-emails-by-metadata`, `semantic-search-emails` |
| Calls and meetings | 3 | `get-call-recording`, `search-call-recordings-by-metadata`, `search-meetings` |
| Workspace and identity | 3 | `list-workspace-members`, `list-workspace-teams`, `whoami` |

Records and attributes form the largest group, with seven tools. Notes come next with four, and each of the remaining four groups has three.

The names show some differences between groups. Notes and emails each have two search tools, one ending in `-by-metadata` and one beginning with `semantic-search-`. Call recordings have a metadata search tool, while meetings are covered by `search-meetings`.

Tool names beginning with `create-`, `update-` or `upsert-` occur only among records, notes and tasks. Every email, call and meeting tool begins with `get-`, `search-` or `semantic-search-`. In the workspace and identity group, two tools begin with `list-` and the third is `whoami`.